**Upgrade guide: moving an async tool loop between Claude Mythos versions**

Async tools let an application answer a slow custom tool call on the Messages API immediately and deliver the outcome in a later message while Claude continues working. A newer Claude Mythos version isn't always listed on the same platforms as the version it replaces, so check your platform before changing the model ID.

**Where the upgrade changes nothing.** Claude Mythos 5, 5.1 and 5.2 all support async tools on the Claude API, Claude Models on Google Cloud (Anthropic managed), Claude Models on Google Cloud (Google managed) and Microsoft Foundry (hosted on Anthropic).

**Where no version is listed.** Claude Platform on AWS and Microsoft Foundry (hosted on Azure) list none of the three for async tools.

**From `claude-mythos-5` to `claude-mythos-5-1`.** Amazon Bedrock lists both versions. Amazon Bedrock (bedrock-runtime) lists Claude Mythos 5.1 but not Claude Mythos 5, so this step gains a platform.

**From `claude-mythos-5-1` to `claude-mythos-5-2`.** Amazon Bedrock (bedrock-runtime) lists both versions. Amazon Bedrock's list stops at Claude Mythos 5.1, so this step loses a platform.

Claude Mythos 5.1 is therefore the only Mythos version listed on both Bedrock offerings. Whichever version you run on bedrock-runtime, async tools work through InvokeModel only, not through Converse, and they aren't available in AWS GovCloud.

**Confirming in code.** An application on the Claude API can verify the new model before its first request. Look the model up in the Models API and read `capabilities.async_tools.supported`, which reports whether that model supports async tools.